**Halting every Compose project from one deployment directory**

Stopping a compromised Claude Enterprise MCP tunnel on Docker Compose is complete only when each project from the deployment directory is down. Wait for the Owner to archive the tunnel, since stopping sooner could leave an attacker's tunnel client as the only one connected. Additional projects each take this command:

```bash
docker compose -p <name> down -t 0
```

The stack itself is stopped from the deployment directory with `docker compose down -t 0`.